**Q: I assumed old local Cowork tasks would just sit on the laptops after we move to unified Claude. Do people need to save anything first?**

Yes, they do. Turning on unified Claude doesn't pause the cleanup on members' computers. With the HIPAA configuration applied, Claude Desktop still permanently deletes Cowork (local mode) tasks that stay inactive for longer than `cleanupPeriodDays`, a Claude Code managed setting that is 30 days by default. Running or opening a task counts as activity.

Before an Owner turns on unified Claude, ask members to copy any work they need out of their task folders to a location that your records policy allows. Those folders are in `local-agent-mode-sessions`, inside the Claude Desktop data folder, and each holds one task's transcript, uploaded files, and outputs.